`vault_id` is the only path parameter of the beta Claude API endpoint Retrieve a Vault, `GET /v1/vaults/{vault_id}`. Its type is string, and it holds the unique identifier of the vault to fetch. A vault stores credentials for use by agents during Claude Managed Agents sessions. With an ID such as `vlt_011CZkZDLs7fYzm1hXNPeRjv`, the request path becomes `/v1/vaults/vlt_011CZkZDLs7fYzm1hXNPeRjv`.